**Q: Every MCP event already has an `eventId`, so I was planning to copy or hash it into the `webhook-id` header. Any reason not to?**

Yes: the MCP Events extension (SEP-3415, created 2026-10-05, Final) says `webhook-id` MUST NOT be derived from `eventId`. That value comes from the upstream system, may not be header-safe, and is shared by every subscription the event matches.

Your server generates `webhook-id` itself. It is high-entropy and consists only of ASCII letters, digits, `_` and `-`. It is unique per message, where a message is one event on one subscription or one control envelope, and it is reused across retries of that message. Control envelopes, the non-event bodies of type `gap`, `terminated` or `verification`, use the form `msg_<type>_<random>`.